**Q: My understanding is that with the Zoom Meeting SDK in React Native I should initialize again each time a user opens a meeting. Is that how it's meant to work?**

No. In the lifecycle recommended by the Zoom plugin for Claude (a partner-built plugin in anthropics/knowledge-work-plugins), `initSDK` runs once. It comes right after the app has wrapped its tree with `ZoomSDKProvider`, and it is given three kinds of input: `jwtToken`, `domain`, and logging options. What the flow places ahead of meeting actions such as `joinMeeting` or `startMeeting` is a check of `isInitialized()`, not another call to `initSDK`. The plugin adds one caution: should initialization or authentication fail, stop and rotate the token before you retry.